**The trigger on `clear_tool_uses`**

`clear_tool_uses`, a context editing edit on the Claude API (beta), is trigger-based. The application sets a token threshold, and once the conversation crosses it, the API clears the older matching blocks before the request reaches the model. This Anthropic Python SDK value, passed as `context_management` together with `betas=["context-management-2025-06-27"]`, sets the threshold at 150,000 input tokens:

```python
context_management = {
    "edits": [
        {
            "type": "clear_tool_uses_20250919",
            "trigger": {"type": "input_tokens", "value": 150_000},
            "keep": {"type": "tool_uses", "value": 1},
        },
    ]
}
```

Clears invalidate the prompt cache from the edited point forward.